Intuit QuickBooks in Claude lets users choose what to share with Claude and disconnect at any time. To disconnect QuickBooks:

1. Go to Plugins at claude.ai/plugins.
2. Find "Intuit QuickBooks."
3. Click the "..." button.
4. Click "Disconnect."

Intuit's privacy statement, at https://www.intuit.com/privacy/statement/, has the details on how Intuit handles the data.